ClickHouse Cloud, a fully managed analytical database, has three kinds of users according to its Claude Marketplace listing: data engineers, developers and AI agents. The listing says that these users rely on it to query millions of rows per second. Two of the groups are people and the third is software, so the stated audience includes agents as well as humans.